**What values are legal for `agent` when calling `client.beta.sessions.create`? TypeScript, Claude Managed Agents.**

There are three forms, and all of them rely on an agent that was created beforehand with `client.beta.agents.create`.

1. The ID alone: `agent: agent.id`.
2. An object that names the version along with the ID: `agent: { type: "agent", id: agent.id, version: agent.version }`.
3. The `agent_with_overrides` form, which replaces the agent's `model`, `system` or `tools` for that one session only.

The third form does not remove the need for an agent. Those three settings belong to the agent object, and an override reaches no further than the session that carries it. Check the TypeScript SDK repository or the Managed Agents docs for the exact fields of `agent_with_overrides` instead of guessing them.